Chen is building an internal admin panel for a biotech lab, where staff can see and tidy the service logins and host rules that Claude has in Slack. He expects to write two different clients.

One pattern serves both in the Claude Tag API (beta, Claude Enterprise plans). Logins are credentials and host rules are domain entries, and both belong to a bundle. Under `https://api.anthropic.com/v1/organizations/claude_tag`, they live at `/bundles/{bundle_id}/credentials` and `/bundles/{bundle_id}/domains`. On those paths, `GET` lists and `POST` adds. With `/{id}` appended, `GET` reads one item, `POST` updates it and `DELETE` removes it.

Reading a credential never shows its secret. Deleting a credential deletes its secret too and can't be undone, so his panel should ask for confirmation. Some credential types, such as OAuth sign-ins, are read-only in the API and are changed in claude.ai.